A parser that assumes the first block of a response holds the answer may have worked when Claude Sonnet 5.5 ran with thinking off. After a move to adaptive thinking on Claude Sonnet 5.6, it can fail while the Claude API raises no error, because the first blocks may be `thinking` blocks. The same migration leaves progress updates between tool calls empty by default, so the code that reads responses has to change. Thinking also uses up part of the limit set by `max_tokens`, which Java and PHP call `maxTokens` and C# and Go call `MaxTokens`.